**Bug fixes, small changes and team debugging from Slack**

A team might want a bug investigated and fixed the moment it is reported. It might want a quick code review or modification, like a small feature or a refactor prompted by team feedback. Or its discussion might already hold error reproductions and user reports that should shape how a problem gets debugged, which Anthropic calls collaborative debugging. These are the three uses Anthropic named on December 8, 2025 for delegating tasks to Claude Code from Slack.